A beekeeping advice service runs a coordinating agent and a helper that reviews hive inspection notes. Its Python backend has a list of threads for the conversation and no obvious label saying which one belongs to the helper.

In Claude Managed Agents (beta, header `managed-agents-2026-04-01`), the field `parent_thread_id` answers this. Each session thread has it: the value is null on the primary thread and non-null on child threads. With the Python SDK, one expression returns a child:

```python
child_thread = next(
    thread
    for thread in client.beta.sessions.threads.list(session.id)
    if thread.parent_thread_id is not None
)
```

This picks the first child in the listing. The resulting `child_thread.id` is what the backend passes when opening that thread's event stream. The choice matters for live text, because a connection previews only the thread it reads, and the session-level stream previews just the primary thread.